**Our MCP group is arguing with another group over who owns a topic. Should we vote on it internally first, like we do for design disputes?**

Take this one directly to the Core Maintainers. SEP-2149, the Final Model Context Protocol governance proposal created 2025-01-15, reserves local resolution for technical and design disagreements within a group's scope. Working Groups handle those through lazy consensus → vote → escalation, and Interest Group Facilitators attempt rough consensus before escalating.

Five kinds of disagreement skip the group level: scope disputes (whether a topic falls within the charter), authority disputes (whether the group has the right to decide), cross-group conflicts, code of conduct or behavioral concerns, and membership or participation disputes. Your case is a cross-group conflict.